**Annotated listing: a Python agent that talks to GitHub over MCP**

Claude Managed Agents can use tools, data and services hosted elsewhere by connecting to Model Context Protocol (MCP) servers. The MCP connector that does this is a beta feature, with the header `managed-agents-2026-04-01`. The Python SDK call below creates such an agent.

```python
agent = client.beta.agents.create(
    name="GitHub Assistant",
    model="claude-opus-5-6",
    mcp_servers=[
        {
            "type": "url",
            "name": "github",                              # (a)
            "url": "https://api.githubcopilot.com/mcp/",   # (b)
        },
    ],
    tools=[
        {"type": "agent_toolset_20260401"},                    # (c)
        {"type": "mcp_toolset", "mcp_server_name": "github"},  # (d)
    ],
)
```

**(a)** The label for this connection. It reappears at run time: MCP tool events in the session event stream carry this value, which tells you which server a tool event belongs to.

**(b)** The address of GitHub's remote MCP server. A credential does not accompany it. Agent creation only declares which servers to connect to, and session creation provides the authentication by pointing to a vault that was registered in advance. Splitting the work this way keeps secrets out of a definition meant for reuse, and it lets two sessions of this agent sign in with separate credentials.

**(c)** The built-in agent toolset, which can be listed alongside MCP tools in the same array.

**(d)** The entry that brings the server's tools to the agent, matched to (a) by name.

One property is not visible in the code. Sessions are stateful, and a transcript persists until you delete it. The feature is not eligible for zero data retention (ZDR), with the exception of self-hosted Managed Agents under Legacy ZDR.